**Q: In the Research Desk workshop, is it enough for the filing analyst to write the scorecard file, or does it have to do more?**

Writing the file is not enough. The "Scorecard delivered" criterion of the filing-analysis rubric in the Research Desk (workshop sample code in anthropics/cwc-workshops) requires that `/mnt/session/outputs/scorecard.json` exists, parses as a single JSON object, and contains every required field with the documented types. Numbers must be written as numbers, `guidance_tone` and `confidence` must come from the allowed values, and list fields must stay within their caps. The criterion adds one more condition: the analyst agent's final reply must contain the same JSON. An analyst that saves a valid file but leaves the JSON out of its final reply does not meet it.